Arjun, who maintains internal tools for a chain of gyms, notices that his Zoom Team Chat bot acts on any request sent to its address. He asks how the server can tell that a request really came from Zoom.

The answer is signature verification, done before any event is handled. The Team Chat webhook guide in the partner-built Zoom plugin, in Anthropic's knowledge-work-plugins repository, says an endpoint without verification is vulnerable to fake webhooks. Its `verifyZoomWebhookSignature(req)` function computes an HMAC-SHA256 with the secret token, compares it with the `x-zm-signature` header, and throws an error on a mismatch. The guide places the call first in the route:

```javascript
// ✅ GOOD
app.post('/webhook', (req, res) => {
  verifyZoomWebhookSignature(req);
  // ... handle event
});

// ❌ BAD
app.post('/webhook', (req, res) => {
  // No verification - vulnerable to fake webhooks!
});
```